**Architecture decision record: tools for a report-generation agent**

**Context.** A reporting agent on Claude Managed Agents (beta) reads input files in its sandbox, runs commands on them and saves a finished report. The agent is defined with the Terraform provider as an `anthropic_beta_agent` resource.

**Options.** The built-in toolset `agent_toolset_20260401` can be narrowed from either end. Option A keeps the default, in which tools are on, and adds a `configs` entry with `enabled` set to false for each unwanted tool. Option B turns the baseline off through `default_config.enabled` and enables the required tools one by one.

**Decision.** Option B, because three of the eight tools are needed and five are not. The resource's `tools` argument is:

```hcl
tools = [
  {
    agent_toolset_20260401 = {
      default_config = { enabled = false }
      configs = [
        { bash = { enabled = true } },
        { read = { enabled = true } },
        { write = { enabled = true } },
      ]
    }
  },
]
```

**What the agent gets.** `read` reads a file from the sandbox filesystem, `write` writes a file there, and `bash` runs bash commands in a shell session.

**What stays off.** `edit`, which performs string replacement in a file, is disabled, as are `web_fetch` and `web_search`. So are the two pattern tools: `glob`, for fast file matching with glob patterns, and `grep`, for regex searches in text.

**Revisiting.** If reports later need targeted replacements or pattern searches through the dedicated tools, one more entry such as `{ grep = { enabled = true } },` enables that tool.